The correlation table in the On-Call Kit's fictional `test-failures.md` example, from Anthropic, includes two rows that route a problem to an owner. A test that is green locally, red in CI and reads wall-clock time or the network usually has a hermeticity bug, a dependence on conditions outside the test; it goes to the test owner via CODEOWNERS and is not an infra incident. A row marked unverified, and so only a hypothesis, links one test flaking over 10% with flakes clustered on one runner class to resource contention. It goes to the runner-infra owner with a suggested temporary skip that has an expiry.